**Storage folder in Claude Desktop on third-party (3P)**

**Storage folder**, in **Settings > Desktop app**, shows where the user's Claude files folder is. If the user changed it from `~/Claude/` (or `~/Documents/Claude/` on legacy installs), an administrator who is copying their data notes the folder on the old device before quitting the app and copies that folder. The folder used before the change must be copied too, because projects that already had a folder there keep using it. Versions before 19.9903.0 show the location under **Cowork files** in **Settings > Cowork**.